The conflicts gate in the matter-close skill, part of the litigation-legal plugin in Anthropic's claude-for-legal repository, is labeled unbypassable. Before closing, the skill tells Claude to look for the matter's slug (its identifier) in `_log.yaml`, the matter log. If the slug is missing, Claude is to refuse. The refusal explains that either the slug is wrong or the matter was never intaken through `/litigation-legal:matter-intake`, and it advises checking the slug first, since a matter that was never intaken has no row to update and no file structure to close.